The grow-pipeline skill in Anthropic's Small Business plugin is a chain of four steps. It opens with a web-native market read that supplies context. It then triggers three other skills in order: `lead-finder` builds the prospect list, `outreach-composer` writes the copy, and `crm-autopilot` keeps the record. The business owner gives an approval at every handoff between steps. Each chained skill retains its own gates, meaning the points where it stops for the owner's decision, and grow-pipeline does not loosen any of them.